**I started writing out every built-in tool with `"enabled": true` for my Claude Managed Agents agent, and it feels like busywork. Can the list hold only what I don't want?**

Yes. The `agent_toolset_20260401` entry, which supplies the built-in tools, has a `default_config` object whose settings cover the whole toolset. With `"enabled": true` there, the tools start out switched on, and `configs` shrinks to the exceptions:

```json
{
  "type": "agent_toolset_20260401",
  "default_config": { "enabled": true, "permission_policy": { "type": "auto" } },
  "configs": [
    { "name": "web_fetch", "enabled": false },
    { "name": "web_search", "enabled": false }
  ]
}
```

This agent loses the two web tools and keeps the others, `bash` included. Since anything unlisted stays on, name both web tools unless the job needs the web. The request is `POST /v1/agents` under the `managed-agents-2026-04-01` beta.